**When the information is stuck in a picture**

Lena, a school librarian, received last year's borrowing figures as a screenshot of a bar chart, with no spreadsheet behind it. She also has a box of scanned photographs from the school's history that need short written descriptions for a display. She had started squinting at the bars and typing estimates by hand.

Claude, Anthropic's AI assistant, can analyze images. It interprets the content of an image and helps with tasks such as analyzing chart data or describing what is depicted. Lena can give Claude the screenshot and ask, "What does this chart show about borrowing across the year?" For the display, she can give Claude one of the scanned photographs and ask, "Describe what is depicted here." The chart request draws on Claude's help with chart data, and the photograph request draws on its ability to describe an image.